Daniel Jacobson's second recommendation for Claude Cowork, given in Anthropic's Q&A with HubSpot leaders, was to "connect everything." Jacobson, HubSpot's Director of Product Management for Developer Products, told teams to wire up connectors, the integrations with other tools, before spending time prompting. The reasoning was that the leverage isn't the model but the model with access to Slack, transcripts, Calendar, issue tracker and Gmail. Jacobson said a daily briefing that pulls live data is worth ten generic productivity tools.